`tools` in the example response of Get Agent (Amazon Bedrock), the beta Claude API endpoint for retrieving a Managed Agents agent, holds two entries: one of type `agent_toolset_20260401` and one of type `mcp_toolset`. The second names a server from `mcp_servers` through `mcp_server_name`. Each entry has a `configs` array and a `default_config` that is enabled with an `always_ask` permission policy.

```json
"tools": [
  {
    "configs": [],
    "default_config": {
      "enabled": true,
      "permission_policy": {"type": "always_ask"}
    },
    "type": "agent_toolset_20260401"
  },
  {
    "configs": [],
    "default_config": {
      "enabled": true,
      "permission_policy": {"type": "always_ask"}
    },
    "mcp_server_name": "example-mcp",
    "type": "mcp_toolset"
  }
]
```